An intern lined up a grid of numbers on a slide by pressing the tab key between values, and the columns keep drifting out of line. The formatting standards of the pitch-deck skill in the Pitch Agent plugin, published in Anthropic's anthropics/financial-services repository, flag this as critical: "Tables must be actual table objects, NOT text with tab spacing." The reason given is that text with tabs will never align properly and looks unprofessional. The instruction is to always create proper table objects, so the intern deletes the tabbed text and rebuilds the grid as a real PowerPoint table. For anyone building the slide at the XML level, the standards point to the companion file `xml-reference.md`, whose table implementation part holds the XML patterns.